A C# developer working on a property-listing editor has written five nearly identical catch blocks around a Claude API call, for 400, 401, 403, 404 and 422. Each one logs the problem and gives up.

Those blocks can be merged. In the Claude API C# SDK, all 4xx exceptions also inherit from `Anthropic4xxException`, so one clause for it covers classes such as `AnthropicBadRequestException`, `AnthropicForbiddenException` and `AnthropicNotFoundException`.

A 429 is a 4xx status too, which means `AnthropicRateLimitException` inherits from the same class. Since rate limits belong to the retryable category, that clause should come first:

```csharp
catch (AnthropicRateLimitException)
{
    // 429: back off and retry
}
catch (Anthropic4xxException)
{
    // other 4xx: do not retry
}
catch (AnthropicApiException)
{
    // base class
}
```